Complete user interfaces, data schemas and executable logic can be generated in Bubble's editor and still be edited visually afterward. Generating them draws on the full range of Bubble components and workflows and on the built-in issue checker, which resembles in spirit a type-checker on source code. Edits are applied only after they have been proposed and the user has approved them. This is the workflow of the Claude-powered Bubble AI Agent.